**Q: RFdiffusion's in-silico success criteria for binders?**

There are three, from the RFdiffusion paper by Watson et al. (Nature 2023, PMC10468394). A binder design counts as an in-silico success when its monomer pLDDT, a structure-prediction confidence score, is > 80, its interaction pAE (predicted aligned error) is < 10, and its monomer RMSD to the design model is < 1 Å. Anthropic's binder-gauntlet skill, in the anthropics/life-sciences repository, lists these values in its thresholds reference, using the pLDDT and RMSD marks as conventions for the monomer check and the pAE mark for re-predicting the complex. It notes that the pAE cutoff of 10 is calibrated for AlphaFold2 with initial guess.